Elena's data team already has several hosted agents in its workspace. She spends her day in Claude Code and would like to hand work to those agents from there.

The `mcp-server-typescript/` quickstart in Anthropic's claude-quickstarts repository wraps the Sessions API of Claude Managed Agents as nine MCP (Model Context Protocol) tools. With them, Claude Desktop, Claude Code, or claude.ai can list the agents in a workspace, start sessions, and relay messages to them. Eight tools map 1:1 to endpoints. The ninth, `wait_for_idle`, turns the event stream into one request/response call. The server creates no agents of its own, so Elena works with the ones her team already has. Two controls affect exposure: the HTTP entrypoint binds loopback by default, and `ALLOWED_AGENT_IDS` limits which agents a bearer-token holder can reach.